**Q: I'm an Owner on our Claude Enterprise account and compliance asked me to accept the BAA. Is my role enough?**

It isn't, unless you are the Primary Owner. In a Claude Enterprise organization, accepting the Business Associate Agreement (BAA) and enabling HIPAA is reserved for the Primary Owner alone. Other Owners and Admins can't complete the flow on the organization's behalf. The way forward is to ask your Primary Owner to sign in to Claude and finish the enablement personally, starting from Organization settings > Data and privacy. Let them know beforehand that the change can't be reversed from organization settings once the BAA has been accepted.